**Q: Claude for Government rollout. No "Sign in with your organization" option in Claude Desktop. Cause?**

The managed configuration did not reach the app. When that option is absent from the Claude Desktop sign-in screen, work through these steps:

1. In your device management console, confirm that the configuration was delivered to the device.
2. Check the diagnostic report, available from the Help menu in Claude Desktop, which shows the configuration the app loaded.
3. Fix whatever those two checks turn up.
4. Fully quit Claude Desktop and reopen it.

On a correctly managed device, the sign-in screen offers **Sign in with your organization** and hides the claude.ai option.